# Troubleshooting: an MCP SDK is behind schedule

**Symptom.** A Model Context Protocol (MCP) specification release is six weeks away, and a Tier 1 SDK has no beta.

**Is a deadline missed?** Tier 1 SDKs owe a beta 1.5 months before the release and a stable version before the specification is published. The beta date gives developers of clients and servers half a month to raise issues before hard freeze, when specification changes narrow to critical fixes. Check what is lacking: the deadlines apply to features required by the tiering policy, so missing experimental features or extensions do not count. For an SDK in another tier, the same beta schedule is encouraged.

**Who hears about it?** Release managers take a missed beta or stable milestone to the Core Maintainers and the SDK Working Group, and they report it in the release guidance.

**Will the release slip, or the SDK be demoted?** The specification release is not postponed for a late SDK, and the delay does not automatically alter the SDK's tier.

**Does the delay hold back a SEP?** A SEP, a proposal reviewed by the Core Maintainers, can reach Final status without any SDK implementation. Final depends on the sponsor verifying all required artifacts, among them the specification changes, the reference implementation, and whatever conformance tests are required. A place in the release then depends on the SEP being Final with its pull request merged by soft freeze, 2.5 months before release, a date that has already passed by the time betas are due.